The FHIR Developer agent skill for Claude Code includes knowledge of resource structures and cardinality rules in HL7 FHIR R4, the standard for healthcare data exchange. Cardinality rules determine which fields are required and which are optional. Both topics are part of the specialized FHIR R4 knowledge that the skill provides to Claude Code.